**Q: I'm on the Max plan, and a friend of mine is on Pro. We're both curious about having Claude Code react when a build finishes. I think we both qualify for the MCP events beta, but we'd have to switch it on ourselves. Is that correct?**

That is correct on both counts. Event subscriptions from Model Context Protocol (MCP) servers, announced for Claude Code on December 15, 2026, are a beta on the Pro, Max and Ultra plans, so both of your plans are covered. The beta is opt-in. Each of you would start Claude Code v2.1.345 or later in a local terminal with the environment variable `CLAUDE_CODE_EXPERIMENTAL_MCP_EVENTS=1`. The build example also requires an MCP server that offers such events.